**Why a personal detail may be missing after a Claude memory import**

An export from another AI service can include family details or interests, yet some of them may be absent from Claude afterward. Claude may not keep imported personal information that is unrelated to work. The reason is the design of Claude's memory feature, which prioritizes work-related topics to improve Claude's effectiveness as a collaborator. Specific items can still be added by hand from the memory settings.